Amara is writing a search tool for a finance team's documents and needs a service that turns text into embeddings, the vectors stored in a vector database for retrieval. She plans to use Claude for the answers and asks which provider to pair with it. An evaluation answer in the Claude Cookbook guide "Retrieval augmented generation" (July 2, 2024), reflecting the documentation of that time, named Voyage AI as Anthropic's recommended embeddings provider. Voyage AI offered customized, domain-specific models, for example for finance and healthcare, as well as bespoke fine-tuned models for individual customers. The guide itself uses Voyage AI embeddings through the Python `voyageai` library:

```python
%pip install voyageai
```

Following it requires a Voyage AI API key in addition to an Anthropic one.